# Pre-launch checklist for a tool that Claude will call from code

Use this list before enabling a user-defined tool for programmatic tool calling, the Claude API feature in which a script in the code execution container (version `code_execution_20260120` or later) invokes your tool. The running example is `query_database`, which returns customer revenue rows.

**Output contract**

- [ ] The description documents the result format, for example: "Returns a JSON array of objects with `customer_id` (string) and `revenue` (number)." Claude deserializes the result in code and depends on that structure and those types.
- [ ] The result is structured and machine-readable, such as JSON.
- [ ] Only necessary data is returned, which minimizes processing overhead.

**Safety of the returned string**

- [ ] You have identified which fields come from external sources or user input. Results are delivered as strings and can hold anything, including code snippets or executable commands that the execution environment might process.
- [ ] Those fields are validated, because output that gets interpreted or run as code opens a code injection risk.

**Reply message**

- [ ] The reply to a pending programmatic call has this form:

```json
{
  "role": "user",
  "content": [
    {
      "type": "tool_result",
      "tool_use_id": "toolu_01",
      "content": "[{\"customer_id\": \"C1\", \"revenue\": 45000}]"
    }
  ]
}
```

- [ ] No code path adds a sibling block like the one below. Its presence invalidates the message, even when it follows the last result:

```json
{ "type": "text", "text": "What should I do next?" }
```

- [ ] Shared reply logic tells the two call types apart, for example by checking the `caller` field on the `tool_use` block. The results-only rule binds programmatic calls alone, so replies to regular client-side calls can keep their trailing text.